**Keyword work in Adspirer Search Ads: what's covered?**

The Claude marketplace listing for Adspirer Search Ads, a paid search agent for Google Ads and Microsoft Advertising (Bing Ads), names three kinds of keyword work. First, it handles keyword research and match types, the settings that govern how closely a search must resemble a keyword for an ad to show. Second, it harvests high-intent search terms. Third, in the listing's words, it "prunes the negative keywords draining budget." These are capabilities the listing claims, presented as part of the work Adspirer does in building search campaigns and continuing to manage them after launch.